**Continuing a Claude Code session on a different account**

With telemetry or feature flags turned off, moving a session across accounts became a checked step in Claude Code 2.1.359, released on January 5, 2027. In the terminal, Claude Code began asking before the session continues on another account. A `claude -p` run began stopping before it continues another account's session. Each check has its own override: pass `--allow-account-switch` to let the `-p` run go ahead, and set the variable below to remove the terminal question.

```
CLAUDE_CODE_DISABLE_ACCOUNT_DIALOG=1
```